**`server_tool_use`, `mcp_tool_use` and `connector_text`: what to remove**

These three content block types can need removal in Resumable Messages, a Claude Platform beta, when you prepare an unfinished turn for a new `user` message because no resumption token is usable. Delete each `server_tool_use` or `mcp_tool_use` block that has no result and isn't skipped. Delete each `connector_text` block too, if no tool call or `fallback` block follows it.